Each time a cyclist uploads a ride log to a coaching app, the backend should set the already-configured analysis agent to work. During testing, the developer also wants to watch it happen.

For conversational and Outcome runs in Claude Managed Agents, the runtime code loads the agent and environment IDs from config or env and creates a session, which is one run. In Python the call has this shape:

```python
sessions.create(agent=AGENT_ID, environment_id=ENV_ID,
                async_tools={"type": "enabled"},
                resources=[...], vault_ids=[...])
```

Printing `https://platform.claude.com/workspaces/default/agents/sessions/{session.id}` gives a live Console view, with `default` swapped for the workspace slug. If the job depends on MCP servers, credentials or locked-down hosts, a cheap probe turn comes before the real task. Order matters: the code opens the event stream first and sends the kickoff message afterward. No `agents.create()` call belongs in this per-upload path.